**We're on the Enterprise plan with an IP allowlist and tenant restrictions turned on for our Claude organization. That also limits who can message Claude Tag in Slack, doesn't it?**

It doesn't. The IP allowlist and tenant restrictions are Enterprise plan controls for your Claude organization, and neither one covers the messages people send Claude in Slack. Don't rely on them to govern those Claude Tag messages. The organization's IP allowlist is also separate from an IP allowlist your team keeps on one of its own services. That second kind decides which networks may reach the service, and it's where Anthropic's outbound IP addresses go when sessions run in an Anthropic-hosted environment.